`.build()` sits in the middle of the `SessionCreateParams` chain in the Anthropic Rust SDK, not at its end. For a Claude Managed Agents (beta) session, `.agent(...)` and `.environment_id(...)` are set on the builder before it. Further settings, such as `.async_tools(...)` and `.budget(...)`, are chained onto the `SessionCreateParams` value after it.

```rust
let params = SessionCreateParams::builder()
    .agent(&agent_id)
    .environment_id(&environment_id)
    .build()
    .async_tools(BetaManagedAgentsSessionAsyncToolsParams::enabled())
    .budget(BetaManagedAgentsBudget::limit(cap));
```

Here `cap` is a `BetaMonetaryAmount` whose amount is in cents ("500" is $5), and the budget can't be added after the session is created.